Marcus builds internal tools on Windows. He has a PowerShell script, `C:\scripts\get-gateway-key.ps1`, that pulls his gateway key from a vault, and he wants Claude Code to call it. He pasted the path straight into his settings file, and the single backslashes broke the JSON.

The key he needs is `apiKeyHelper`, which names a command that Claude Code runs to fetch the credential for an LLM gateway, his company's proxy to the model provider. The script itself can be one line that prints only the key:

```powershell
vault kv get -field=api_key secret/llm-gateway/claude-code
```

In `%USERPROFILE%\.claude\settings.json`, Marcus references the PowerShell invocation and escapes each backslash in the JSON string by doubling it:

```json
{
  "apiKeyHelper": "powershell -NoProfile -File C:\\scripts\\get-gateway-key.ps1"
}
```

Claude Code runs the helper through the system shell, which is why a PowerShell invocation works on Windows.